**How do I make a Claude Code mod return "ask" for any GitHub MCP tool that might change the repo, while leaving the reads alone?**

Handle `tool.check`, the event where Claude Code decides whether a tool call may run, and match tool names starting with `mcp__github__`:

```javascript
on('tool.check', { tool: /^mcp__github__/ }, async ($, e, next) => {
  const decided = await next(e)
  if (e.isReadOnly || decided.decision === 'deny') return decided
  return { decision: 'ask', reason: 'This tool can change the GitHub repository' }
})
```

`await next(e)` gives Claude Code's own decision. Read-only calls and calls that were already denied pass through with that decision unchanged, and every other matching call gets an `ask`. For an MCP tool, `e.isReadOnly` is `true` when the server sets the tool's `readOnlyHint` annotation to `true`, so it reflects the tool's own report. The field requires Claude Code v2.1.304 or later.